A software architect is sketching a diagram for a team presentation. He wants to show, as a real example, how a large company's product reaches Anthropic's models, and he needs to label the connection correctly.

For Amazon's Alexa+, the label is Amazon Bedrock. Anthropic's case study "Claude and Alexa+" states it in one sentence: "Alexa+ accesses Claude through Amazon Bedrock." His diagram therefore has three parts in order: Alexa+, then Amazon Bedrock as the route of access, then the Claude models that Anthropic said are helping power Alexa+.

The arrangement belongs to a broader relationship. Anthropic described the Alexa+ collaboration as part of its ongoing partnership with Amazon, and the case study lists the Anthropic product involved as the Claude Platform. He can cite Anthropic for the Bedrock connection on his slide.